**Q: Total beginner here. I clicked the link to install Claude Code for VS Code and my editor never opened. What now?**

An install link for the Claude Code VS Code extension hands off from your browser to your editor. When the browser asks whether it may open the editor, allow it.

You can also skip the link and install from inside the editor. Press `Cmd+Shift+X` on Mac or `Ctrl+Shift+X` on Windows and Linux, then search for "Claude Code".

Should that search not list the extension, there is a manual route: download the `.vsix` file for your platform from Open VSX and run **Extensions: Install from VSIX** from the Command Palette.